A used-bicycle marketplace wants price statistics recalculated for every frame category, and nobody is waiting on the answers. Its developer currently loops through the categories with one live call after another, assuming that bulk submission can't involve running scripts.

The Messages Batches API on Claude Platform accepts the code execution tool, so batched requests can have Claude run Bash commands and work with files in a sandboxed container. The tool is defined like this:

```json
{"type": "code_execution_20250825", "name": "code_execution"}
```

Code execution tool calls in a batch are priced the same as those in regular Messages API requests. Without `web_search_20260209`, `web_fetch_20260209` or a later version in the request, that means billing by execution time: a 5-minute minimum, 1,550 free hours per organization per month, and $0.05 USD per hour, per container beyond that. With one of those web tools, only standard token costs apply to code execution.